Before a valuation meeting, Marcus, an analyst at a family office, was asked what a business was worth based on the cash it should generate, and how much the answer would move if the assumptions were off. The dcf skill in the Daloopa plugin for Claude addresses both parts. Its listing in the Claude marketplace reads "Discounted cash flow valuation with sensitivity analysis." Discounted cash flow, abbreviated DCF, values a company by bringing expected future cash flows back to present value. Sensitivity analysis shows how the result changes as inputs change, which was the second thing Marcus had been asked. He passed over comps, the Daloopa skill built on peer multiples, because the request was about cash flows. The plugin describes its skills as powered by Daloopa's institutional-grade data.